Sometimes you want to throw away Claude's response and send the request again, slip an extra message into the conversation, or construct a tool result by hand. The default behavior of the beta Claude SDK tool runner is to record each tool-call turn for you, adding the assistant message and results. To do any of those three things, edit the runner's messages within the loop body, a technique called taking over message history.